**Auto mode checks on a gateway that needs pre-release betas off**

Some LLM gateways, reached by Claude Code through `ANTHROPIC_BASE_URL`, work only with `CLAUDE_CODE_DISABLE_EXPERIMENTAL_BETAS=1` in place. If `/status` shows **Auto mode server** as `Disabled` from the start on such a gateway, there is no need to drop that variable to get auto mode's server-side checks sent. Leave it, and set one more in the developer's shell or user settings. Where the betas variable comes from managed settings, put the extra one there also. The variable to add is `CLAUDE_CODE_AUTO_MODE_SERVER=1`.